**Q: We want to point a Managed Agents session at an open-source project that takes pull requests from anyone. What precautions should we take?**

Read the project's `.claude/skills` directory before you mount it, and go ahead only if you trust the repository. Claude Managed Agents (beta) loads the skills in that root directory at session start with no review step, and the agent treats them as instructions. A merged outside pull request could therefore have added or changed a skill, and tools like `bash` and `web_fetch` let such instructions have real effects. The guidance has two parts: restrict mounts to GitHub repositories you trust, and inspect `.claude/skills` first whenever the repository accepts outside contributions.